**`/goal`: failures that clear it**

A Claude Code `/goal`, the completion condition that keeps Claude working across turns, is cleared when a turn fails on an error you have to fix. Such failures include:

- an exhausted credit balance
- a context overflow that auto-compaction couldn't clear
- a model that isn't available

The list isn't exhaustive. After fixing the cause, set the goal again with `/goal <condition>`.